New Code sessions in Claude Desktop that run on Claude Opus 4.6 or Claude Sonnet 4.6 began opening in Auto mode with release v20.24353.0 (2027-01-05). An administrator who does not want sessions on these two models to start that way has to set the managed configuration key `autoModeEnabled` to `false`; without that value, the Auto mode start applies.